You have chosen a demanding project for Claude Fable 5, perhaps a system rewrite too ambiguous for earlier models, and you wonder how much to define up front. Hand the model the whole arc. Ask Claude Fable 5 to work out the scope, invite it to raise clarifying questions about anything unclear, and then have it do the work. Those three steps of scoping, clarifying, and carrying out are the recommended handling for a task harder than you would assign to prior models.